# Design note: an approval queue for Managed Agents tool calls

This service shows pending tool calls from Claude Managed Agents sessions (beta) to a reviewer, and it must survive restarts.

**What enters the queue.** Two things can pause a session: a call to a custom tool, which our system runs, and a call that needs confirmation under a permission policy. The session emits the call as `agent.custom_tool_use`, `agent.tool_use` or `agent.mcp_tool_use`. The service reads the call's `evaluated_permission` (`evaluatedPermission` in Java and PHP, `EvaluatedPermission` in C# and Go) and queues it when the value is `ask`. The reviewer's decision is sent as a `user.tool_confirmation` event.

**Subagents.** In multiagent sessions, blocking events from a subagent are cross-posted by the server to the primary thread, so the service can see them there.

**Rebuilding after a restart.** For a paused session, the starting list is `stop_reason.event_ids` on the most recent `session.status_idle` event, the event that signals the agent is waiting for input. The service filters that list:

- `ask` alone does not prove that a call is undecided, since an approved call keeps showing it. The service looks through the session's events for its own confirmation and sends no second one if it finds it.
- A call whose session thread has terminated is skipped.
- A call is also skipped if its thread shows an `agent.tool_result` or `user.custom_tool_result` for it that the service did not send.

**Known limit.** In sessions with async tools, the idle event's list can be incomplete, so the rebuild also covers calls in the event history that still wait for an answer.